**Picking a model for a sampling experiment, and it has to honour `top_k`**

I'm setting up a small study that varies `top_k` and `top_p`. I believed any Claude model would do. Which ones are real candidates?

**Answer:** Only a short list qualifies, and only on API version `2023-06-01`, because `2026-10-21` rejects `temperature`, `top_p` and `top_k` on every model. Under `2023-06-01`, the accepting models are Claude Opus 4.6, Sonnet 4.6, Haiku 4.5 and Opus 4.5, the last of these until it retires on 2027-01-22. Older models that Amazon Bedrock and Google Cloud Vertex AI still serve accept them as well, and those platforms set their own retirement schedules. Rule out Opus 4.7 and later, which return a 400 for any of the three, and Sonnet 5.6, Sonnet 5.5, Sonnet 5 and Haiku 5.5, which reject non-default values.